**What is "market scan" at World Wide Technology?**

Market scan is a research tool that the sales engineers at World Wide Technology (WWT) wanted for preparing customer conversations. It handles the research behind each customer engagement, which leaves sales engineers more time for the conversation itself. Under traditional delivery it did not work out. "We tried and failed twice to build that application," said Marc DeSantis, Senior Director responsible for WWT's AI Center of Excellence, in Anthropic's case study. The third attempt succeeded because business teams shaped the tool with Claude the way they needed it to look.